An instructional coach supports both a second-grade classroom and a tenth-grade class. Looking at worksheets for each, he asks how much room students get for their answers and why there are no boxes drawn around it.

Both questions are settled by the `k12-lesson-differentiation` skill from the repository anthropics/k12-teacher-skills. On its Design pages, the printable US-Letter pages a teacher edits in Claude, an answer space is white space under its prompt with nothing drawn around it. That means no border, however faint, no rounded corners and no fill. The skill tells Claude to size the space by grade: a 2nd grader's answer needs close to three inches, and a 10th grader's needs at least an inch and a half. The coach should therefore expect open, unframed room on both sheets, with more of it for the younger writers.